A solo developer, Kofi, deploys the Modal demo from anthropics/claude-quickstarts, starts a session, and sees no Sandbox. The webhook log says `REFUSED`.

The cause is a work item with no per-session secret. The demo normally gives each Modal Sandbox only that secret and keeps the environment key in the webhook function. Some environments do not issue per-session secrets, and when an item arrives without one, the webhook force-stops it and logs `REFUSED`.

To run such items anyway, Kofi can add this setting to the Modal secret:

```sh
ALLOW_ENVIRONMENT_KEY_IN_SANDBOX=true
```

It places the environment key inside the Sandbox, where the agent's bash commands can read it, and it also restores skill downloads. It should be used only when every session in the environment trusts every other.